One linked workspace left unarchived is enough for the API to turn down the request, since all of them have to be archived. A refusal also comes back during the 3 hours after archiving detaches a bucket, a wait that applies if a bucket was attached to the workspace. Both conditions govern the same operation on Claude Platform: deleting the user profile of an Enterprise Frontier Safeguards (EFS) customer.